**We use a mix of open and closed models. With Ramp Router, do we still need a connection per provider?**

You don't need to build a separate connection for each provider. The Claude Marketplace listing for Ramp Router, an AI router powered by Claude, says businesses can reach supported open and closed models through one integration. Your application connects to Ramp Router's single endpoint, and the models it supports are available from there. The word "supported" is the condition: the single integration covers the open and closed models that Ramp Router supports, so a team should check that the specific models it relies on are among them.